**Briefing: the Liquid LSP plugin from Shopify**

Liquid LSP is a plugin made by Shopify and listed in the Claude plugin marketplace. Its page is at https://claude.com/marketplace/plugins/liquid-lsp, and the listing describes it in one line: "LSP integration for Shopify Liquid templates via the Shopify CLI theme language server."

*Who makes it.* The marketplace entry credits Shopify as the maker. Shopify's name also appears twice in the description, once for the templates that the plugin targets and once for the tool that it works through.

*What it provides.* The plugin supplies LSP integration. LSP stands for Language Server Protocol, and it accounts for the second half of the plugin's name.

*What it covers.* The files in scope are Shopify Liquid templates, which account for the first half of the name.

*How it works.* The integration runs through the Shopify CLI theme language server, where CLI means command-line interface. That language server is the component named as the route between the plugin and its support for Liquid templates.

*How widely it is installed.* The marketplace page showed 1,847 installs for Liquid LSP when this briefing was prepared.